`/new-leads` and `/pipeline-report` are commands in the Windsor.ai for CRM & Pipeline plugin for Claude. The first lists new leads and contacts of the last 7 days with source, owner and stage, plus the leads with no follow-up yet. The second gives a CRM pipeline report by stage, value and owner from HubSpot, Salesforce, Pipedrive, GoHighLevel, Zoho or ActiveCampaign.

```
/new-leads
/pipeline-report
```